An engineering lead runs a bot that fixes failing builds. He worries that a newer Claude version in the same family will either solve fewer tickets or raise the bill.

Anthropic's coding benchmarks address both worries. No upgrade within a family solved fewer tasks, and most upgrades cost less per solved task. Two exceptions on SWE-bench Pro problems cost more per solved task and also solved more: Claude Opus 5 against Claude Opus 4.8, and Claude Fable 5.2 at `high` effort against Claude Fable 5.1. Effort is the parameter that governs how much thinking, tool calling, and self-verification the model does.

The result outside coding was different. On the research benchmark DeepResearch Bench II, Claude Fable 5.2 cost less per task than Claude Fable 5.1 at each effort level and scored lower. He should test the upgrade on his own build failures, and test any research feature separately.